**Q: How many hook events does Claude Code have, and do I need to learn them all?**

Claude Code fires around 30 hook events over the course of a session, and you don't need to know all of them. A hook is deterministic code attached to a fixed point in the agentic loop, and the events line up with the moments where you might want to step in: a session starts, prompts come in, tools get called, and the turn ends. Most people keep returning to a small handful, including PreToolUse, PostToolUse, Stop, SubagentStop, PreCompact, PostCompact, InstructionsLoaded and SessionStart. When you need something outside that group, the hooks reference lists every event.